Two developers at a small software shop have an afternoon to read up on attacks. Ravi's server has tools that return state handles. Mei is writing the desktop app that connects to servers and signs users in. They want to know where each should start.

MCP's security guidance sorts topics by what you build. For Ravi's MCP server, whose tools return state handles, State Handle Hijacking matters most. For Mei, who builds an MCP client (the OAuth client acting on behalf of a user), three topics matter most: Mix-Up Attacks, OAuth Authorization URL Validation, and Server-Side Request Forgery.

MCP's Security Best Practices covers attacks and how to prevent them, and Security Considerations gives the requirements in the specification.